**Q: I figured the main reason Gambit Robotics uses Claude is that it can read recipe cards from photos. Isn't text recognition the big selling point?**

Text recognition is part of it, but Gambit ranks other abilities higher. In Gambit Robotics' kitchen device, Claude uses optical character recognition (OCR) to read recipe text from photos, and that includes handwritten recipes. Co-founder Nicole Maffeo, quoted in Anthropic's case study, set the priority this way: "OCR matters, but reasoning and extended context matter more." She added that "Claude's real differentiator is its ability to reason through complex, real-world situations while maintaining long-running context and natural conversation."